After a bucket is attached to a workspace for Enterprise Frontier Safeguards (EFS), calls to the Messages API may fail with a 503 status. Waiting a minute and then sending the call again is the remedy, and real traffic should be held back until the setup has been verified. The error that describes this condition is `storage_not_ready`.